**Practice set: will this change to a Managed Agents session work?**

Each exercise concerns an existing session in Claude Managed Agents, meaning a running agent instance that was created earlier. Decide on the outcome before reading the answer.

**1. A script renames the session from "Draft" to "Invoice parser fix".**
This works. `title` is the human-readable name on the session object, and an update can override it.

**2. A service tags the session with ten labels in `metadata`.**
Updating `metadata` is allowed, but ten is too many. The object takes user-provided key-value pairs up to a maximum of 8 keys.

**3. An update swaps in a different list of MCP servers.**
This works, because the session-local `agent.mcp_servers` can be overridden, as can `agent.tools`.

**4. The same update also sets `vault_ids`, the references to MCP credentials.**
The request is rejected. `vault_ids` is create-only, so it has to be supplied when the session is created.

**5. A session was created with a `budget`, its spend cap, and the team wants a higher one.**
This is permitted: an update can only change or remove `budget`. The amount is in cents, so "500" is $5.

**6. A monitor waits for `status` to equal `archived`.**
It never will. `status` is one of `idle`, `running`, `rescheduling` or `terminated`. The object also has a unique `id`, a `type` that is always `"session"`, and ISO 8601 `created_at` and `updated_at` timestamps.

**7. After running `ant beta:sessions delete --session-id "$SID"`, a developer wants the event history back.**
It is gone. Deletion is permanent and takes the event history, the container and the checkpoints with the session.